**How to fill in the title page of the FDA-Clinical-Protocol-Template.md protocol template**

Anthropic's anthropics/healthcare repository on GitHub includes the clinical-trial-protocol skill, which bundles a protocol template at `assets/FDA-Clinical-Protocol-Template.md`. The template is a suggested format for Phase 2 and 3 trials funded by the National Institutes of Health (NIH) and run under an FDA Investigational New Drug (IND) or Investigational Device Exemption (IDE) application. Its title page can be completed in six steps.

1. **Write the title.** The template asks for a title that is easy to remember, recognizable by administrative support staff, and different enough from other protocol titles to avoid confusion. It states the goal as "Brevity with specificity and neutrality." If the study has a short title, such as an abbreviation, give it here; it can then stand in for the full title throughout the document.
2. **Enter the identifiers.** These are the Protocol Number and, if one is available, the National Clinical Trial (NCT) number.
3. **Name the Principal Investigator.**
4. **Name the IND or IDE sponsor, if applicable.** In the template's definition, the sponsor is whoever takes responsibility for and initiates a clinical investigation. That can be an individual, a pharmaceutical or medical device company, a governmental agency, an academic institution, a private organization or another organization.
5. **Name the funder.** The "Funded by" line takes the NIH Institute or Center (IC).
6. **Add the version number and date.** The version line has the form `v.<x.x>`. All versions should carry both a number and a date, and the date follows the international day-month-year order with the month written out, as in 23 June 2015.

The instructions for these fields appear in italics in the template, and italic instruction text should be deleted from the finished protocol.